Consider a Rust service that runs self-hosted Claude Managed Agents sandboxes and now wants its sessions to use memory stores. The Rust SDK does not mount stores, and switching to C#, Java, PHP, Ruby or the `ant` CLI worker would not help. Neither Claude Platform on AWS nor Claude Models on Google Cloud (Anthropic managed) offers the feature at all. Where it is offered, those sessions need a worker from the Python, TypeScript or Go SDK: `EnvironmentWorker`, or its `handle_item()` / `handleItem()` / `HandleItem()` method.